**The pause in a code execution stream**

After Claude's Bash command has streamed in, a Claude API stream (`"stream": true`) pauses while the sandbox runs it. The client does not have to assemble output from fragments, because the finished result comes complete in one `content_block_start` event. To link it to the call, compare `tool_use_id` with the call's ID, then read `stdout`, `stderr`, `return_code` and `content`. The block to handle is `bash_code_execution_tool_result`.

```json
{
  "type": "bash_code_execution_tool_result",
  "tool_use_id": "srvtoolu_xyz789",
  "content": {
    "type": "bash_code_execution_result",
    "stdout": "   A  B  C\n0  1  2  3\n1  4  5  6",
    "stderr": "",
    "return_code": 0,
    "content": []
  }
}
```